**Q: What does "Company 101" cover in the chart list of Anthropic's initiating-coverage skill, and how many charts go in it?**

"Company 101" is the name of one group of required charts in Task 4 (Chart Generation) of the initiating-coverage skill, which ships in the equity-research plugin of Anthropic's financial-services repository. The group has seven charts:

- chart_05: Company Overview/Timeline
- chart_06: Key Milestones Timeline
- chart_07: Organizational Structure
- chart_08: Product Portfolio Overview
- chart_09: Customer Segmentation
- chart_15: Market Size Evolution (TAM)
- chart_16: Competitive Positioning Matrix

TAM stands for total addressable market. The numbering is not continuous: it runs from chart_05 to chart_09 and then jumps to chart_15 and chart_16, because charts 10 through 14 are assigned to other groups.